To store a Notion API key that gets substituted into headers and never into request bodies, a Claude Managed Agents (beta) developer creates an `environment_variable` credential in an existing vault and reads back where substitution applies. In Python:

```python
env_credential = client.beta.vaults.credentials.create(
    vault_id=vault.id,
    display_name="Notion API key for sandbox",
    auth={
        "type": "environment_variable",
        "secret_name": "NOTION_API_KEY",
        "secret_value": "ntn_your-secret-here",
        "networking": {
            "type": "limited",
            "allowed_hosts": ["api.notion.com"],
        },
        "injection_location": {"header": True},
    },
)
if env_credential.auth.type == "environment_variable":
    location = env_credential.auth.injection_location
    print(
        f"header: {location.header}, body: {location.body}"
    )  # header: True, body: False
```

The printout includes `body` even though the call never set it. Resolved values for both booleans always come back in the response's `injection_location`.